Priya maintains a TypeScript library and has just typed the wrong file path, `src/utils/foo.ts`, at the end of her Claude Code prompt. She wants the entire path gone without tapping Backspace sixteen times.

`Ctrl+W` does it in one press. In the Claude Code prompt, this shortcut deletes back to the previous whitespace and pays no attention to punctuation, so slashes and dots don't stop it. The same press would remove a complete `--flag=value`. Claude Code stores the deleted text for pasting, and `Ctrl+Y` brings it back. This whitespace-based convention applies in Claude Code v2.1.261 and later.

Had only the extension been wrong, `Ctrl+W` would take too much. To delete just the previous word, which here is `ts`, Priya would press `Option+Delete` on macOS or `Ctrl+Backspace` on Windows.